`Claude Code is not turned on for your organization` is the text of a 403 error that can hit every request in a Claude Code session that had been working with Claude for Government (early access). The likely cause is that the **Claude Code** switch, found under Product availability on the **Config** page, was turned off while Claude Code was running. Turn the switch back on at the level that turned it off, and the next request succeeds.